**Marking labels and people in Canopy**

For overlapping groups of user pictures, a 2px white border goes around each circular avatar, which comes at 24px, 32px or 40px and displays uppercase initials. To tie a label badge to its label, the background reuses the label color at 15% opacity, on a pill shape 20px in height with text set at 11px. Both rules are written in the Canopy build plan, `prompts/canopy/BUILD_PLAN.md`, the specification of a JIRA-like app in Anthropic's `riv2025-long-horizon-coding-agent-demo` repository, now archived.